Refuse the tool call: that is what an MCP server or gateway should do when its rule depends on the caller and the agent's JWT from self-hosted Claude Managed Agents names none. Tokens that can name no caller include those for tool listings, those for subagent calls, and all tokens in sessions created by the server API key. When a caller is named, under single sign-on, it is the session's creator and not an approver, since the model picks each call. The name arrives in the `actor_sub` and `actor_iss` claims.